Go-to-market (GTM) teams that want to reach their always-on per-account agents without leaving Claude have a plugin for that purpose in the Claude marketplace. Its listing claims that direct access to these agents helps a team drive the next best action and win more deals. The agents come from Actively AI, the tagline reads "1:1 account agents for GTM teams", and the plugin is named Actively.